An operations lead at a small travel startup also handles hiring, vendor contracts and half of customer support. Nearly everything his team knows is discussed in Slack, and he wants help that several colleagues can direct in the same place.

Claude Tag works this way. According to "The Claude Tag guide for startups", which Anthropic published on November 13, 2026, using it has three parts. First, add @Claude to a Slack channel where the team's context lives. Second, add connectors; the guide's examples include GitHub, Linear and Sentry. Third, have the team assign and steer tasks together.

The guide argues that Claude Tag is in many ways suited to how startups work, because startups frequently move at a fast pace with lean teams wearing many hats. The operations lead would begin with a channel that already holds the background his tasks depend on.